Ten engineers working with AI agents can take on workloads that traditionally need twenty or thirty, Anthropic claims. The figure illustrates how team size no longer has to rise in step with the complexity of a system, and Anthropic presents the effect as making developers more effective, not as replacing them. Breaking that linear link is ranked as the most strategic benefit in the article "What are the key benefits of transitioning to agentic coding for software development?"